`CMA_STORE__CREDENTIALS_ENCRYPTION_KEY` and `CMA_STORE__CREDENTIALS_ENCRYPTION_KEYS_RETIRING` work as a pair during a database restore of self-hosted Claude Managed Agents. They apply together when the encryption key has been rotated since the backup was taken. Place both in the server's Secret or `.env` before starting it:

```bash
CMA_STORE__CREDENTIALS_ENCRYPTION_KEY=<newest-key>
CMA_STORE__CREDENTIALS_ENCRYPTION_KEYS_RETIRING=<key-at-backup-time>
```

The first takes the newest key. The second, with `RETIRING` in its name, takes the key that the server had when you made the backup.